**Enabling a Zoom WebSocket subscription**

A Zoom WebSocket subscription is enabled inside a Server-to-Server OAuth app. The steps given in the Zoom plugin's `setup-zoom-websockets` skill for Claude are these:

1. In the app, go to **Feature** → **Event Subscriptions**.
2. Add an Event Subscription.
3. Select **WebSockets** as the method type.
4. Select the events to subscribe to, for example `meeting.created` or `meeting.started`.
5. Save, and an endpoint URL is generated.